**Q: We're a defense contractor. A colleague says the April 2025 authorization of Claude on Vertex AI lets us use it with controlled unclassified information. True?**

That misstates what Anthropic announced. Its April 2, 2025 announcement said defense contractors and agencies can use Claude on Google Cloud's Vertex AI in environments authorized up to DoD Impact Level 2 (IL2) when working with non-controlled unclassified information. The stated condition is "non-controlled," so the IL2 statement does not extend to controlled information. Anthropic said the IL2 authorization enabled a broader range of defense use cases within that limit. It described use with more sensitive Department of Defense workloads as something that future IL5 compatibility would enable.